Under `always_allow`, a Claude Managed Agents tool runs as soon as the agent calls it, with no approval step. A custom tool, which your application executes, is handled a little differently: its call is delivered to your application marked `allow`. Two kinds of tool use this permission policy unless told otherwise, namely the built-in agent toolset (`agent_toolset_20260401`) and custom tools. It can also be stated explicitly:

```json
"permission_policy": { "type": "always_allow" }
```